One client of a writing-assistant platform uses Claude in two ways. Its staff draft memos with it, and it resells the assistant to its own subscribers. The platform's router sends everything from that client the same way.

The client is an eligible end customer, meaning it has a direct agreement with the platform and meets Anthropic's criteria for zero data retention (ZDR). Eligibility doesn't extend to all of its traffic. When an eligible end customer serves Claude to its own customers, only its internal use can get ZDR.

For models covered by the Platform Zero Data Retention terms, traffic splits into two groups. Eligible end customers' requests go through a workspace with ZDR, and ineligible end customers' requests go through a separate workspace with 30-day retention. So the staff memos can use the ZDR workspace, while the subscribers' requests go through the 30-day retention workspace.